# Pre-release checklist for a streaming research assistant on Claude Opus 5.6

The assistant uses the Claude Messages API with streaming, thinking, the web search server tool and one client tool (a tool run by the application) named `get_weather`.

- [ ] **Streaming works from a shell.** The `ant` command-line tool returns a streamed reply when given `--stream`:

  ```bash
  ant messages create --stream --model claude-opus-5-6 \
    --max-tokens 1024 --message '{role: user, content: "Hello"}'
  ```

- [ ] **The idle timer accepts empty thinking events.** Claude Opus 5.6, like Claude Sonnet 5.6, sends a thinking block's summary only once that thinking has finished, if the block gets a summary at all. Empty `thinking_delta` events received before then reset the timer.

- [ ] **Paused turns continue.** Server tools such as web search can produce the stop reason `pause_turn`. The application sends the paused response back unmodified in a later request.

- [ ] **Truncated responses are retried.** When the `max_tokens` limit cuts off a response during tool use, the application repeats the request with a higher limit.

- [ ] **Tool crashes reach Claude.** With the weather backend switched off, the next `user` message contains a block with the call's ID, the error text and the error flag:

  ```json
  {
    "type": "tool_result",
    "tool_use_id": "toolu_01A09q90qw90lq917835lq9",
    "content": "ConnectionError: the weather service API is not available (HTTP 500)",
    "is_error": true
  }
  ```

- [ ] **Strict tool use is on.** The `get_weather` definition includes `"strict": true`, so each completed call matches its `input_schema`. This setting is a remedy for invalid calls, such as one that leaves out a required parameter.